**Why the `ant` CLI is unaffected by the self-hosted sandbox code**

The `ant` CLI gains no dependencies and no changes from the code that runs self-hosted sandboxes for Claude Managed Agents, although both sit in the anthropics/anthropic-cli repository. The sandbox dispatcher ships as its own binary, apart from `ant`. The dependencies are kept apart because the sandbox code, all of it licensed under the Apache License 2.0, lives in the `sandboxes/` directory, which is an independent Go module defined by `sandboxes/go.mod`.